**Claude Tag Bundles in the Anthropic Ruby SDK**

Claude Tag Bundles gained features across two December 2026 releases of the Anthropic Ruby SDK. Version 2.21.0, dated 2026-12-14, added read-only repositories to Claude Tag Bundles. Version 2.25.0, dated 2026-12-22, added support for creating Claude Tag Bundles, for renaming them, and for Claude Tag Bundle credentials and domains.